Hardened authorization is one of the changes in the fifth spec release of the Model Context Protocol (MCP). As Anthropic's Claude changelog described it on July 28, 2026, authorization in MCP now aligns with production OAuth 2.0 and OIDC deployments. This lets MCP servers connect to enterprise identity systems, with Entra and Okta given as examples, without workarounds.